**I'm new to this and tend to write pretty loose prompts. Is there any advice on how to phrase one for Ralph Loop?**

The Ralph Loop plugin's listing in the Claude plugin marketplace gives this advice: "Write prompts with explicit completion criteria and success metrics for best results." Completion criteria state when the task counts as finished, and success metrics state how the outcome is measured. Both belong in the prompt you pass to the `/ralph-loop` command. That text matters because the plugin re-feeds the same prompt to Claude on every iteration. The advice fits the listing's description of suitable work, which includes well-defined projects with clear success criteria and greenfield development with automated verification.